**Q: Image is hosted online. Minimal fields to reference it in a Claude request from Python?**

Two fields inside `source`: `type` set to `"url"`, and `url` set to the image's address. A URL image block in the Claude API carries nothing else in its `source`. The `media_type` and `data` keys belong to the base64 form, in which the image is sent inline. With a URL, your client code does not have to read the image or base64-encode it.

```python
response = client.messages.create(
    model="claude-opus-5-6",
    max_tokens=16000,
    messages=[{
        "role": "user",
        "content": [
            {"type": "image",
             "source": {"type": "url", "url": "https://example.com/image.png"}},
            {"type": "text", "text": "Describe this image"}
        ]
    }]
)
```

Here `client` is an `anthropic.Anthropic()` instance from the Python SDK.